`agents/grader.md` is the file that the grader reads in the eval workflow of Anthropic's skill-creator skill, found in the claude-plugins-official repository. To grade a test run, Claude either spawns a grader subagent or grades inline. The grader reads `agents/grader.md`, evaluates each assertion against the run's outputs, and the results are saved to `grading.json` in each run directory. Grading is the first part of Step 4, which starts after all runs are done.